**Annotated configuration: reading a least-privilege `tools` array (Claude Managed Agents beta, Python)**

This array equips an agent that answers customer tickets. It drafts replies, consults a help center and checks orders.

```python
tools = [
    {
        "type": "agent_toolset_20260401",
        "default_config": {
            "enabled": False,
            "permission_policy": {"type": "always_ask"},
        },
        "configs": [
            {"name": "read", "enabled": True,
             "permission_policy": {"type": "always_allow"}},
            {"name": "write", "enabled": True,
             "permission_policy": {"type": "auto"}},
            {"name": "web_fetch", "enabled": True,
             "allowed_domains": ["help.example.com"],
             "permission_policy": {"type": "auto"}},
        ],
    },
    {
        "type": "custom",
        "name": "lookup_order",
        "description": "Look up one order by its ID. Returns the status, the items, and the delivery date.",
        "input_schema": {
            "type": "object",
            "properties": {
                "order_id": {"type": "string",
                             "description": "The order ID from the ticket"},
            },
            "required": ["order_id"],
        },
    },
]
```

**`"enabled": False`.** Without this line, all eight built-in tools would be available. With it, only the three named in `configs` are.

**`always_ask` in `default_config`.** This is the fallback permission policy, which holds calls for approval. If a teammate enables another tool later and gives it no policy, that tool inherits `always_ask`.

**`auto` on `write` and `web_fetch`.** Under `auto`, the server allows, denies or pauses each call. A ticket that steers the agent toward these two tools can do no more than alter sandbox files or open help center pages, so neither requires `always_ask`.

**The missing `bash`.** Tickets come from outsiders, and `bash` holding a credential is a risky companion for such text. The recommended replacement is a single-purpose custom tool. An agent that cannot give up `bash` should have each call approved through `always_ask`.

**`lookup_order` with no policy.** Custom tools default to `always_allow`, which is acceptable here because the tool only reads and the application checks its calls, confirming that the order belongs to whoever sent the ticket. The application runs the tool and keeps the order API key, so the agent holds no credential.